An agent team teammate in Claude Code can end up on a different model than requested without any notice, whereas a top-level subagent in an interactive session comes with a warning about the swap. Both cases occur when the requested model is excluded by `availableModels`, the administrator's allowlist, and Claude Code uses a fallback model so the request still runs. If the override is a family alias and newest-permitted-version substitution operates (Anthropic API and Claude Platform on AWS), that substitution is used. Versions before v2.1.222 gave aliases the ordinary fallback regardless of provider.